# Pasting a tab summary into the prompt by hand

A wine importer's agent works across several distributor sites. To keep Claude oriented, the developer plans to append a hand-written note about open tabs to each user message.

The browser toolset in Anthropic's Python and TypeScript SDKs (beta) already has a place for that information, and every custom driver must fill it. It is the state report, which lists all open tabs and what changed since the previous report. In TypeScript, a subclass of `BetaAbstractBrowserToolset20260801` supplies it as the `browserState` constructor option:

```typescript
super({
  ...options,
  browserState: () => ({
    tabs: backend.tabs().map((tab) => ({
      tab_id: tab.id,
      title: tab.title,
      url: tab.url,
      active: tab.id === backend.active
    })),
    state_changes: backend.drainChanges()
  })
});
```

`backend` is the developer's own browser wrapper. A Python driver defines a `_browser_state` method instead, filling `tabs` from `backend.tabs()` and `state_changes` from `backend.drain_changes()`.